# Pre-launch checklist for Claude Managed Agents sessions

Work through these four checks before shipping a service built on sessions, the stateful resources that run an agent inside an environment.

**1. The platform is covered.** Sessions are a beta feature, identified by the header `managed-agents-2026-04-01`. Beta access exists on Claude Models on Google Cloud (Anthropic managed), Claude Platform on AWS, Amazon Bedrock and the Claude API. Bedrock users should expect to modify most standard samples, and some session guidance does not apply to them.

**2. The model is supported.** Sessions work with these model IDs:

- Opus: `claude-opus-5-6`, `claude-opus-5-5`, `claude-opus-5`, `claude-opus-4-8`, `claude-opus-4-7`, `claude-opus-4-6`, `claude-opus-4-5-20251101`
- Sonnet: `claude-sonnet-5-6`, `claude-sonnet-5-5`, `claude-sonnet-5`, `claude-sonnet-4-6`
- Haiku: `claude-haiku-5-5`, `claude-haiku-4-5-20251001`
- Fable: `claude-fable-5-2`, `claude-fable-5-1`, `claude-fable-5`
- Mythos: `claude-mythos-5-2`, `claude-mythos-5-1`, `claude-mythos-5`, `claude-mythos-preview`

**3. The agent version is a deliberate choice.** To fix the version that a session runs, give `agent` an object with `type`, `id` and `version`. In Python:

```python
pinned_session = client.beta.sessions.create(
    agent={"type": "agent", "id": agent.id, "version": 1},
    environment_id=environment.id,
)
```

Pinning in this way gives exact control over what runs and allows new agent versions to be rolled out in stages, independently.

**4. Transcript lifetime is understood.** A session's transcript remains stored until you delete it. Zero data retention (ZDR) does not cover sessions, apart from self-hosted Managed Agents under Legacy ZDR.